Early in setup, a busy plant manager typed "use what you have" and went out to the floor. He came back expecting the configuration to be saved and instead found a full draft and a question waiting for him.

That pause is the "two turns, never one" rule in the `onboarding` skill of the Claude for Manufacturing plugin. The turn that first shows the full Plant context draft, the plant profile that the other skills read, must end there with a plain ask for a yes. The block is written, and the config page rendered or published, only in a later turn, after an explicit yes given with the draft on the screen.

The skill's reasoning is that "set us up," "carry on" and "use what you have" started the work. They cannot approve a draft that nobody had seen when they were said.